# Test plan for a Python tagging helper

The helper below wraps the Admin API for project tags, which labels claude.ai projects so that reports can group Claude Enterprise usage and cost by code. The API is in beta (beta header `ce-project-tags-2026-10-09`), and the tests can run only for an eligible Claude Enterprise organization, because no other organization has access.

```python
client = anthropic.Anthropic()

def set_cost_code(project_id, code):
    project_tags = client.beta.organization.apps.projects.tags.update(
        project_id,
        tags={"cost_code": code},
    )
    return project_tags.tags
```

It assumes that an owner has created the `cost_code` tag key and that the key accepts `CC-4410`.

**Case 1: classic project.** Pass a `claude_proj_` ID, which identifies a project that bundles chats. Expect the returned tags to include `cost_code` set to `CC-4410`.

**Case 2: new projects experience.** Pass a `chan_` ID, which identifies a project that is one ongoing conversation in which Claude coordinates related work. Expect the same result through the same function. No branch on the ID prefix is needed.

**Case 3: archived project.** Repeat case 1 with an archived project and expect success. The helper has no archive check because archived projects accept tag reads and writes like any other project.

**Case 4: foreign project.** Pass an ID from a different organization. Expect a `404` error, since tags can't be read or set across organizations.

**Case 5: protected project.** Pass a project protected with trusted devices. Expect `404`. This case shows the limit of cases 1 and 2: supporting both kinds of project doesn't cover excluded ones.

Assert on the API response and not on reports, because a change can take some hours to reach them.